**Q: I'm trying out Claude for Manufacturing, and I keep wondering about the awkward case. Say an inspector rejects a part but nobody can find the drawing or spec it supposedly fails. What goes in the report then?**

The report gets flagged as blocking. The plugin's ncr-writeup skill, which writes nonconformance reports (NCRs), tells Claude that if the requirement (a drawing, spec or clause) cannot be located, it should flag the NCR as blocking and say what was searched. It must never assert a requirement. The skill treats blocking here as "a normal, correct outcome," because the requirement citation is the field the whole chain gates on. For this step it directs Claude to read `reference/requirement-citation.md`.